A programming course platform has a Claude batch in which a safety classifier declined several answers. The developer wants those questions answered elsewhere without copying them by hand.

Message Batches have no server-side fallback, so the Python SDK code builds a second batch. Each retry keeps its `custom_id`, names another model in `params`, and takes its text from a saved `prompts` dictionary, because results omit the original request. Below, `client` is `anthropic.Anthropic()` and `batch_id` identifies the ended batch.

```python
retries = []
for entry in client.messages.batches.results(batch_id):
    result = entry.result
    if result.type == "succeeded" and result.message.stop_reason == "refusal":
        retries.append({
            "custom_id": entry.custom_id,
            "params": {
                "model": "claude-opus-4-8",
                "max_tokens": 1024,
                "messages": [
                    {"role": "user", "content": prompts[entry.custom_id]},
                ],
            },
        })

if retries:
    batch = client.messages.batches.create(requests=retries)
    print(batch.id)
```

The `if retries:` check creates the new batch only when something was refused, and `batch.id` is the new batch's ID.